A Claude Code plugin can keep changing on users' machines even after an administrator has turned plugin auto-update off for the whole fleet. This happens with plugins that have a `command` source. Every session, Claude Code re-runs the command of each enabled plugin of that type and installs the result if it changed. The fleet-wide switch, the `DISABLE_AUTOUPDATER` environment variable in managed settings, leaves these runs untouched.